The **Enterprise Frontier Safeguards** card in Anthropic's Verification Portal shows where a company stands in getting EFS, a beta feature on Claude Models on Google Cloud (Anthropic managed). **Apply** means the company still has to apply for EFS. **View** means the company already applied. In the **View** case, check the application's page: if it shows **Finish setup**, click that to reach the terms, and if it doesn't, wait for the decision on the application.